**How do I find Claude Docs documents through the Compliance API? One I found has no versions, which looks broken.**

Use List code artifacts in the Claude Enterprise Compliance API, which lists Claude Docs documents separately from chat messages. You can recognize one by its `artifact_type`, which is `claude_docs`.

The missing versions are normal. For a Claude Docs document, the `versions` list is empty and `published_version_id` is `null`. To get the document's current text, call `GET /v1/compliance/apps/code/artifacts/{artifact_id}/content?multi_file_format=zip` with the artifact's ID. Downloading Claude Docs through the Compliance API is in beta.